The Brightcove MCP server connects Claude to a Brightcove account and exposes roughly 460 tools. The tools named in its Claude marketplace listing include one account tool, `accounts_list_user_accounts`, and a group of ad insights tools whose names begin with `ad_insights_`. Members of that group include the following:

```
ad_insights_get_key_metrics
ad_insights_get_attention_index
ad_insights_get_ad_placement_rate
ad_insights_get_impact_chart
ad_insights_list_milestones
```